# A pairing session on an agent file

Mira and Tomas were editing a Claude Managed Agents definition that their team syncs with `ant apply`, from Anthropic's `ant` CLI 2.18.0 or later. The goal was to attach a skill and settle the toolset's permission policy.

"I'll look up the skill's ID," Tomas said.

Mira pointed out that the skill lived in the repo, at `skills/pr-summary/`. "Give the path to its directory, relative to the agent file. You write an ID like `agent_01...` or `env_01...` only for something these files don't manage. Any other value is sent as written."

Tomas then deleted the `default_config` line, expecting that to reset it.

"Put it back," Mira said. "Deleting a nested key like `default_config`, or the `permission_policy` inside it, isn't a dependable reset, and neither is `{}`. After a deletion, `ant apply` can report no change and keep the old value. Then some other update to this agent can drop the key to its default, and the plan won't show it. Write out the whole value you want, even when it's the default."

They ended with this:

```markdown
---
# agents/summarizer.md
name: Summarizer
model: claude-sonnet-5-6
skills: [../skills/pr-summary]
tools:
  - type: agent_toolset_20260401
    default_config: {permission_policy: {type: auto}}
---

You are a helpful assistant that writes concise summaries.
```

"So deleting never works?" Tomas asked.

"It works for `metadata`. Take a `metadata` key out of the file and it's removed."

He asked whether the nightly deployment that pointed at the agent needed a separate step. It did not: re-running `ant apply` after the edit gives the agent a new version, and whatever references the agent is updated in the same run.